The scorecards table and CSV in the web console of The Research Desk workshop app are assembled by its server, which downloads, validates and tabulates a file from every analyst session. That session output is named `scorecard.json`. The desk's other product, a weekly memo found in the Deployments tab, depends on Claude Managed Agents Deployments, marked "research preview" in the README.